Manual edits across many files tend to leave a few calls in their old form. When the upgrade is from 0.x to 1.x of the `anthropic` Python SDK, those leftovers rarely stay hidden, because almost all of them are type errors under 1.x. A project that has a type checker configured, such as `pyright` or `mypy`, should therefore run it with 1.x installed and treat the reported errors as a list of places still to fix.